**Is there a quick way to rank my Claude API keys by how expensive they are without exporting anything?**

Yes, on the API keys page of the Developer Console. On December 4, 2024, Anthropic added two columns to that page, **Last used at** and **Cost**, along with the ability to sort by any column. Sorting by **Cost** orders your keys by spend. Sorting by **Last used at** orders them by how recently each key was used, which helps you spot the ones that have gone quiet. Screenshots taken before December 4, 2024, won't show these two columns.